# Review comments on a latency proposal for a Claude API service

The draft under review proposes three things: enable fast mode, swap the model, and rewrite the system prompt. These comments apply the rules of the `/claude-api latency-optimize` workflow, where a lever means any change that can shorten a wait.

**1. Fast mode is presented as if it cost nothing.** It belongs with the levers that add spend, as do hedged requests, keep-alives, pre-warming, a longer cache duration, concurrent subagents, a higher effort level and a larger model. Please show what a task costs now and what fast mode would add to it, then say whether the total fits the cost limit.

**2. Availability and price are quoted from memory.** Check a lever's availability, parameters, limits and price in the live documentation before relying on them. If the fetch fails, say so. Where no figures can be had, drop the numbers and size the effect as largest, medium or small.

**3. The model swap touches a pinned item.** The service's model is fixed by contract. By default the workflow leaves anything pinned alone, so remove this edit and name the pin alongside the first proposed change.

**4. The prompt rewrite touches an owned item.** Another team owns this system prompt, and the same default covers it: leave the text as it stands and mention it.

**5. No quality criterion is stated.** Any remaining change that can alter answers needs one. Absent other instructions, it must match today's eval score within the noise between runs. If the user accepts lower quality, record their floor, or fall back to the eval's passing score.